**`ValueError` and `content_block_stop`: where each SDK fails on unparseable tool JSON**

With `eager_input_streaming`, tool input that cannot be parsed at all raises an error. The Python Claude SDK raises `ValueError` from the stream iterator, so the entire `with` block is wrapped:

```python
try:
    with client.messages.stream(...) as stream:
        message = stream.get_final_message()
except ValueError:
    ...  # re-issue the request, with a retry cap
```

The TypeScript SDK builds the input at the `content_block_stop` event and rejects whatever is awaited then: the `for await (const event of stream)` loop if events are iterated, otherwise `await stream.finalMessage()`. One guard there covers iteration and final read together.